The attester's account is one of the fields of a Security posture attestation in claude.ai, which records how an organization stands on a security control. When that account is deleted, Anthropic keeps the fields without it, and the comment, the saved written answer, is kept as well. The person might still be identifiable elsewhere. The Activity Feed can hold a separate record of who attested, and deleting the account does not delete that record.